**Self-hosted means ZDR, correct?**

*My understanding is that Managed Agents can't be zero data retention, but that self-hosting always fixes that. Can someone confirm?*

The first half is right, and the second half is too broad. Claude Managed Agents, a beta product, has the status "not eligible" for zero data retention (ZDR), and webhooks share that status. One exception exists, and it has two parts: the Managed Agents must be self-hosted, and they must be under Legacy ZDR. Self-hosting alone isn't what the exception names. Outside that combination, plan on ZDR not applying. Keep in mind as well that Managed Agents sessions are stateful resources, so their transcripts remain until you delete them.